A student on a course project sets `ALLOWED_ORIGINS=192.168.1.50:6274` for the MCP Inspector and gets a warning instead of access. Frustrated, she empties the variable, hoping that the Inspector will then accept any browser address.

Neither attempt can work. The MCP Inspector, used for testing Model Context Protocol servers, validates the origin that the browser reports against an allow-list. Each entry in `ALLOWED_ORIGINS` must include the scheme, such as `http://` or `https://`, and a scheme-less value is dropped with a warning. A blank value does not disable the check; the Inspector falls back to its default list. No setting turns origin validation off.

Her fix is to write complete origins. Because the variable replaces the default list, she also includes the loopback forms she still uses:

```
ALLOWED_ORIGINS=http://localhost:6274,http://127.0.0.1:6274,http://192.168.1.50:6274
```